**Q: On my Mac, if I have Claude Code search from my home folder, does it crawl through all of Library too?**

Not all of it. Claude Code 2.1.333 changed macOS searches so that two folders are skipped when the search starts above them: `~/Library/Containers` and `~/Library/Group Containers`. The change covers Claude's `find` and `grep`, and it also covers the Grep and Glob tools in the Code tab of the desktop app.

The condition matters. The skip is described for searches that begin at a higher level, such as your home directory or `~/Library` itself, and would otherwise descend into those two folders. The changelog labels this entry as a macOS change.